**Inspecting MCP calls, viewing screenshots and recovering sign-in in VS Code**

To see what Claude asked an MCP server, a VS Code user in the new look uses the tool row's "Request" control. For a full-size screenshot in an editor tab, the new look's image preview has an "Open in editor" button. After an organization's sign-in ends, the error carries a "Sign in again" link, and the error box on the sign-in screen offers "Try again" to recheck startup and the signed-in user. Each of these came to the VS Code extension with Claude Code 2.1.336.